**Passing user input into a slash command template**

A prompt template often needs something from the user at the moment it is invoked, such as a sentence to process. Custom slash commands in the Claude Agent SDK accept parameters in two ways. When the prompt should receive everything the user supplied as one string, write `$ARGUMENTS` in it. When separate values belong in separate places, use the positional forms `$1`, `$2` and onward.

```text
$ARGUMENTS     the full argument string
$1, $2, ...    positional arguments
```